A team lead is deciding whether to send two junior engineers to a conference workshop, and her manager has asked what they would bring back. For the Code with Claude session "Ship your first Managed Agent", the description names three takeaways. The first is a running agent, namely the incident investigator that participants build and ship on Anthropic's Managed Agents platform. The second is the mental model for the server-side loop. The third is a roadmap to production features, with subagents, vaults and memory given as examples. She can report the distinction accurately: the description promises the agent as something that runs by the end, while subagents, vaults and memory are offered as a roadmap. The hands-on work itself is six functions covering an Agent, an Environment, a Session, event streaming and custom tools.